The merger-model skill in Anthropic's anthropics/financial-services repository lists six trigger phrases, the wordings in a request that call for the skill. They appear at the end of the description in its SKILL.md file:

```
Triggers on "merger model", "accretion dilution", "M&A model", "pro forma EPS", "merger consequences", or "deal impact analysis".
```

Any one of these phrases is listed as a trigger for the skill, which belongs to the investment-banking plugin and builds accretion/dilution analysis for M&A transactions.